**Q: Peer comps in the S&P Global Corp Dev tear sheet: which metrics, and who picks the peers?**

For a public target, the trading multiples table in the Corporate Development (Corp Dev) tear sheet of S&P Global's tear-sheet skill compares the company with its peers and a Peer Median column. It has four rows: EV/Revenue (NTM), EV/EBITDA (NTM), Revenue Growth % and EBITDA Margin %. EV is enterprise value and NTM means next twelve months. Peer selection depends on your input. If you provided comps (comparable companies), each one appears in its own column. If you provided none, the skill tells Claude to use the competitors tool to identify 3-5 public peers and pull those four metrics for each.